**The Allowed link URIs field**

**Allowed link URIs** is a field in a connector's listing in Claude's Connectors Directory. It holds the destinations that can skip the **Open external link** confirmation modal when the connector's MCP App sends a `ui/open-link` request after a real user gesture. The developer fills in the field when submitting the listing and can change it when updating the listing.